**Which Claude Platform features fall outside EFS**

Code execution containers and Files API uploads are examples of data stored by other Claude Platform features, and such data is not covered by Anthropic's misuse-detection offering that is compatible with zero data retention. The Batch API and Claude Managed Agents aren't supported by it either. What it does cover on the Claude Platform is Messages API requests. These limits describe Enterprise Frontier Safeguards (EFS) in its public beta, announced November 23, 2026.